Lucia's web agency keeps shared coding conventions in `AGENTS.md`, and she also has a `CLAUDE.md` with instructions she doesn't want to delete. Because Claude Code by default reads `CLAUDE.md` in place of `AGENTS.md`, she has been copying paragraphs from one file to the other by hand.

An import replaces the copying. In Claude Code, a `CLAUDE.md` can pull in another file with an `@path` import, and the imported file loads together with it. Lucia makes sure a `CLAUDE.md` sits next to the `AGENTS.md` and puts the import in it:

```markdown
@AGENTS.md
```

This approach fits two cases: keeping a `CLAUDE.md` found on the project path, and working in a session that can't load `AGENTS.md` directly.